**When work on the following MCP specification begins**

Two months before a Model Context Protocol (MCP) specification ships, maintainers are already planning the one after it, even though the imminent release remains in stabilization. That puts the start of planning 8 months before the following release. Release day for the current specification then does double duty: it ends the next cycle's planning and opens the window in which Core Maintainers review that cycle's proposals. This overlapping step is called next-cycle planning, and it comes from SEP-3398, Release Cycle Updates, the process proposal created 2026-09-17 and accepted 2026-10-14.